**I'm new to this and setting up MCP tunnel management from scratch, including retiring old certificates. I found an archive route under `/v1/organizations/tunnels`. Is that the one to use?**

Not for a new integration. That route is the Claude Admin API's Archive Tunnel Certificate endpoint, which is deprecated and will be removed after a migration window. New MCP tunnel integrations should use `/v1/tunnels` on the Claude API instead. Requests to it send this beta header:

```
anthropic-beta: mcp-tunnels-2026-06-22
```

They authenticate with a WIF token that carries the `workspace:manage_tunnels` scope. The older `mcp-tunnels-2026-05-19` header and `org:manage_tunnels` scope belong to the deprecated Admin API route and are there for existing integrations during the migration window.